The Unreal Engine Skills plugin for Claude Code works with Unreal Editor's tools through what its marketplace listing calls a discover-and-dispatch workflow. That workflow has three steps. First, the plugin lists the toolsets that are available. Second, it describes their schemas. Third, it invokes tools, passing arguments that have been validated. The toolsets come from Unreal's ToolsetRegistry.